Sign-in to a Claude apps gateway on Cloud Run is refused if developers are pointed at a `*.run.app` URL that resolves to a public address, since `/login` rejects such addresses. There are two ways around this. One is making `*.run.app` resolve privately on the network, using Private Service Connect together with a Cloud DNS private zone, which makes the Cloud Run URL acceptable. The other is placing an internal load balancer in front of the service and setting its `https://` origin as the gateway's `public_url`.